"Session memory compaction" is a Claude Cookbook recipe, written by Joe Shamon and published on January 16, 2026, about managing long-running Claude conversations. Such conversations can grow past the context limit, and when they do, important information is lost. The recipe shows, in Python with the Anthropic SDK, how to manage session memory, a structured summary of the conversation that keeps what is needed to continue. It names coding assistants, creative writing tools and customer service agents as examples of apps where managing that memory is critical for continuity and quality.